Sofia's script loops over a hotel group's linked organizations to list their Claude add-ons. One call fails with a 400 and two fail with a 404, and she needs to know which failures are her own typing mistakes.

The script calls the List Plugins endpoint of the Claude API, `GET /v1/organizations/plugins`, and passes `organization_id` to choose a child organization, using a `read:org_audit` key created for all of the parent's linked organizations. The status code points to the cause. A 400 means that the value is neither an organization UUID nor an `org_`-prefixed ID, so she should correct its format. A 404 means that the organization is not a child of the key's parent, or that the Plugins API is not available there. The Plugins API serves Claude Enterprise organizations only, and not Claude Platform (Claude Console) organizations or those with HIPAA readiness enabled.